**Q: Our server accepts anonymous logins. Am I correct that the Claude Security plugin's Early Reachability Audit would treat code behind that login as unauthenticated?**

Correct, provided the anonymous mechanism is the only thing in front of that code. In the Early Reachability Audit, the authentication boundary is the point where the peer's identity is established. A mechanism that can be satisfied without a secret, such as anonymous, null or "none" authentication, does not cross that boundary. Code behind only such a mechanism is therefore classified as pre-authentication. If that code is also sensitive or complex, it belongs in the audit's ranked inventory of early-reachable paths.